**Q: As the Owner, I added an AWS service identity credential to a channel's Claude Tag bundle. Channel managers can't touch those at all, right?**

That's only partly right. A channel manager, an Enterprise plan role for setting up Claude in a specific Slack channel, can't add, change, or rotate credentials that use Claude's own identity. Those are mutual TLS, AWS or GCP service identity, and IAP credentials.

A channel manager can, however, delete such a credential from the channel's bundle, including one that you added as Owner. If that happens, Claude loses access to the service, and the manager can't restore it, because adding this credential type is outside their role. Access comes back only when an Owner or a Claude Tag admin adds the credential again.